Which entries in a long history still matter? A C# service for a crane rental firm faces this question after a restart. Its agent and several subagents have been quoting jobs, and some requests seem to appear twice.

For a Claude Managed Agents session with async tools (beta, header `managed-agents-2026-04-01`), two kinds of call may still wait on a reconnecting client: custom tool calls, and calls whose permission field is `ask`. In C# and Go that field is `EvaluatedPermission`, in Java and PHP it is `evaluatedPermission`, and its base name is `evaluated_permission`. The doubles have a simple cause: the primary thread also lists the calls that its subagents made. The service therefore reads each thread's events from the start, collects those two kinds, and keeps a single entry for each call before filtering further.